`x-api-key` is the header that carries the Compliance Access Key on Compliance API chat requests (Claude Enterprise only), and `anthropic-version: 2026-10-21` goes alongside it. Query parameters define the export. This cURL command uses `-G` with `--data-urlencode` to request an organization-wide list ordered by update time, starting at June 1, 2025, with `limit=100`.

```bash
curl --fail-with-body -sS -G \
  "https://api.anthropic.com/v1/compliance/apps/chats" \
  -H "x-api-key: $ANTHROPIC_COMPLIANCE_ACCESS_KEY" \
  -H "anthropic-version: 2026-10-21" \
  --data-urlencode "order_by=updated_at" \
  --data-urlencode "updated_at.gte=2025-06-01T00:00:00Z" \
  --data-urlencode "limit=100"
```